**Questions and answers: the certified badge in Claude Data**

Certified queries are a beta feature of Claude Data, on by default for Team plans and off by default for Enterprise plans. They are the official queries a data team has approved, and charts built on them carry a badge.

**How does a query become certified?**
Open a chart's query and edit it, then turn on "Certify query." Put any instructions for Claude in "Additional context." Click "Test," and then click "Publish."

**I clicked "Publish." Why isn't the query shown as certified yet?**
A check runs first. The query shows as certified after that check finishes.

**I edited a certified query and saved it, but my version has no badge. What happened?**
That is the outcome for someone without permission to certify. Saving changes is still allowed, but the saved version doesn't carry the certified badge.

**What happens when someone with permission edits it?**
Publishing the changes updates the certified query itself.

**How is a certification removed?**
Turn off "Certify query" and click "Save." The button differs from the one used to certify: certification ends with "Publish," while removal uses "Save."

**Several dashboards lost their badge at once. Why might that be?**
Removing a certification affects more than the chart where it was removed. Dashboards that use that query lose their certified badge, so one person turning off "Certify query" and saving can explain the change.